`user.email` is included in the event attributes of Cowork's OpenTelemetry export on first-party deployments. Admins for whom this is a concern should configure their telemetry backend to filter or redact it. Third-party deployments differ: the attribute is absent there, and users are identified by the `enduser.id` resource attribute instead. OpenTelemetry monitoring for Cowork is available on Team and Enterprise plans once an admin configures an OTLP endpoint.